**`org_external_key_created`: provider and user profile fields**

The `org_external_key_created` activity in the Claude Compliance API feed (`GET /v1/compliance/activities`) records that a CMEK external key config was created. Its `provider` field names the KMS provider backing the key and takes one of four values: `"aws"`, `"azure"`, `"gcp"` or `"unspecified"`. An optional second field, `user_profile_id`, holds the tagged ID of the user profile to which the key is bound. When the key has no such binding, `user_profile_id` is null.